Among the video-generation models documented for the QuickDesign CLI (@quickdesign/cli), one carries the status "budget" and is characterized as a cinematic motion model. It sits in the `video_generate` category and is served through the provider `fal`. That model is Kling 3 Pro, addressed by the slug `kling-3-pro`, and its page belongs to the QuickDesign skill kept in Anthropic's claude-plugins-community GitHub repository.